On Claude Platform, and only there, organization webhooks can alert a platform when a customer's Enterprise Frontier Safeguards (EFS) status might have changed. Requesting access is usually unnecessary for an organization already approved to offer EFS. There are two ways to subscribe an endpoint. In the Claude Console, the option to pick is **Program status updated**. With the API, the endpoint's `enabled_events` list (`enabledEvents` in Java and PHP, `EnabledEvents` in C# and Go) has to include `user_profile.program_status_updated`.